`FileUploadParams` takes an expiry alongside the file content in a Claude Files API upload. In the Anthropic C# SDK (12.41.0 or later, no beta header), `ExpiresInSeconds = 86400` gives the file a lifetime of one day:

```csharp
FileMetadata temporary = await client.Files.Upload(new FileUploadParams
{
    File = new BinaryContent
    {
        Stream = File.OpenRead("doc.pdf"),
        FileName = "doc.pdf",
        ContentType = new("application/pdf"),
    },
    ExpiresInSeconds = 86400,
});
```

This setting isn't a guaranteed-deletion control. Anyone who plans to rely on it for data handling should first read File expiration at `https://platform.claude.com/docs/en/build-with-claude/files.md`.